Usage data for Claude Models on Google Cloud (Anthropic managed), the Claude API that Anthropic runs and you reach through a Google Cloud project, is shown on the Usage page of the Claude Console. It doesn't always arrive immediately. Following your first API call, the page can be empty, because the data can take a few minutes to appear. Check the page again once that time has passed.